`version`, when omitted from an agent update in Claude Managed Agents (beta), no longer guards the write, and the update applies whatever the agent's current version is. If two concurrent updates set the same field or the same `metadata` key, the later value is kept and neither caller receives an error. A request can also fail with a 429 error when too many writes reach the agent at once.